**Questions from a Docker Compose operator about dynamic workflow load**

*What am I provisioning for?*
On self-hosted Claude Managed Agents, dynamic workflows (beta, on by default) let an agent write a script that launches many agents. The script runs inside the server's process as a background workflow run, and the agents that it starts run as threads of the same session.

*Do workflow agents use up the server's allowance for regular turns?*
No. Under the default `scheduler.max_concurrent_turns`, a server has 128 turns for other work, and up to 128 simultaneous workflow agents come on top of those.

*When do I need more hardware?*
Add resources when your runs often get near 128 workflow agents at once. At that point each server should have 4 vCPUs and 8 GiB of memory. Using the Files API adds 1 GiB, for 9 GiB in total.

*A colleague told me to set `limits.memory`. Does that apply to me?*
That advice is for Kubernetes, where `requests.cpu` and `limits.memory` are set under `server.resources` in the server values file. With Docker Compose, you meet the recommendation by sizing the host machine.

*How do I see which runs are open?*
From the directory that holds `docker-compose.yml`, run:

```bash
docker compose exec cma-server sh -ec '
  case "$(uname -m)" in x86_64) plat=linux_amd64 ;; aarch64) plat=linux_arm64 ;; esac
  exec "/opt/cma-server/bin/$plat/cma-server" sched -config /etc/cma-server/config.yaml runs'
```

The listing gives you the session ID and run ID. Replacing `runs` with `end-run <session-id> --all` ends every run in that session, and none of them can be resumed afterward.